**What identifier does the Claude API's delete-profile call expect? Our own customer number?**

No, it expects the ID of the user profile itself. Delete User Profile has one path parameter, `user_profile_id`, which is a string, and user profile IDs begin with the prefix `uprof_`. A typical value is `uprof_011CZkZCu8hGbp5mYRQgUmz9`. You place it at the end of the path `/v1/user_profiles/{user_profile_id}`, so deleting that profile means sending `DELETE` to:

```
https://api.anthropic.com/v1/user_profiles/uprof_011CZkZCu8hGbp5mYRQgUmz9
```

If the value you're holding doesn't start with `uprof_`, it isn't in the form this endpoint takes.